A freelancer building a desktop writing tool has hard-coded the names of the templates that a publisher's Model Context Protocol (MCP) server offers. The publisher keeps adding more, and his menu is always behind.

His client should ask the server. In MCP these templates are prompts, and a client retrieves the available ones with a `prompts/list` JSON-RPC 2.0 request. The operation supports pagination and caching. Pagination uses an optional `cursor` in `params`:

```json
{
  "jsonrpc": "2.0",
  "id": 1,
  "method": "prompts/list",
  "params": {
    "cursor": "optional-cursor-value"
  }
}
```

The example leaves out `_meta`, the request metadata, to stay short; in specification version 2026-07-28 every request MUST include the required `_meta` fields. He can build the menu from the `prompts` array in the result, which can also carry a `nextCursor` for the next page.